A security engineer triaging overnight alerts finds a text-extraction record with no label result. Before asking the employee whether the spreadsheet was corrupt, she wants to know if the file is even to blame.

The answer sits in the `purview_sensitivity_labels` object of the `claude_file_text_extracted` activity, returned by the Compliance API at GET `/v1/compliance/activities`. This object reports on Microsoft Purview sensitivity labels. If its `type` is `"not_checked"`, the label read was either never made or never finished, and the cause is unrelated to what the file contains; a timeout is one example.

```json
"purview_sensitivity_labels": { "type": "not_checked" }
```

Had the file been the problem, being damaged or in an older Office format like .doc, the type would be `"unreadable"` instead. With `"not_checked"` she has no grounds to suspect the spreadsheet, and no label information either.